`drawParticipant`, a Zoom Apps SDK Layers API method, positions a participant's video feed. It takes `participantUUID` (from `getMeetingParticipants()`), `x`, `y`, `width`, `height`, `zIndex` and an optional `cutout` that overrides the default shape. According to the Zoom plugin's guide, immersive mode lets an app draw any participant. The older `participantId` parameter is deprecated, and `participantUUID` replaces it.

```javascript
const { participants } = await zoomSdk.getMeetingParticipants();

await zoomSdk.drawParticipant({
  participantUUID: participants[0].participantUUID,
  x: 50, y: 100,
  width: 500, height: 400,
  zIndex: 1,
  cutout: 'person'  // Override default if needed
});
```